**How a FHIR API should report errors**

Every error a FHIR API returns should describe the problem in an `issue` array whose entries give `severity`, `code` and `diagnostics`. A lookup for a patient that does not exist could yield the entry `{"severity": "error", "code": "not-found", "diagnostics": "Patient/123 not found"}`. The enclosing body declares `"resourceType": "OperationOutcome"`. Using this OperationOutcome resource for all error responses is an item on the implementation checklist of the fhir-developer skill in Anthropic's Claude for Healthcare plugin.